**Q: MCP Events, poll mode. What do I call to subscribe before I start polling?**

Nothing, because poll mode has no separate subscribe step. In the MCP Events extension (SEP-3415, created 2026-10-05, for protocol revision `2026-07-28` and later), the client calls `events/poll` with the event name, the subscription arguments and a cursor. The cursor is an opaque, server-defined value that lets a client resume.

Your first `events/poll` call passes a `null` cursor, and that call bootstraps the subscription. The server holds no protocol-required state for it. The method `events/subscribe` belongs to webhook mode, where it registers a callback URL. Poll mode is available only for event types whose `delivery` list in `events/list` includes `"poll"`.